**Chat and Cowork unified** is an organization setting that Claude Science set-up may ask an Owner to turn on, on a Team or Enterprise plan. Claude Science is the beta feature that adds scientific research tools to Claude. Before agreeing, the Owner should check who gets **Chat and Cowork unified**, because the setting can reach the whole organization.